A Java application that targets Claude Models on Google Cloud (Google managed) declares two artifacts, through Gradle or through Maven as shown here:

```xml
<dependency>
    <groupId>com.anthropic</groupId>
    <artifactId>anthropic-java</artifactId>
    <version>3.27.0</version>
</dependency>
<dependency>
    <groupId>com.anthropic</groupId>
    <artifactId>anthropic-java-vertex</artifactId>
    <version>3.27.0</version>
</dependency>
```

Go follows the same two-part pattern for this offering. A Go developer runs `go get` once for `github.com/anthropics/anthropic-sdk-go/v2` and once more for `github.com/anthropics/anthropic-sdk-go/v2/vertex`.